"Put recurring work on a schedule" is a lesson in the Claude Academy course "Introduction to Claude Tag", and its title states a capability of Claude Tag: work that repeats can be scheduled. The lesson is the third and last in the part "Shape how Claude works in your channels". It follows the lesson on proactivity, which means letting Claude reply without being tagged.